**One of our teams has special model access under Claude Enterprise. What happens to that when we switch to Claude Desktop on our own cloud account?**

Model settings in your Claude Enterprise organization stay there, so you need to choose. For restricted models and access programs, a move to Claude Desktop on 3P (Claude Desktop on a third-party provider) leaves three paths. You can turn them on for the cloud account, keep some Claude Enterprise seats for that work, or stop using them.

If your organization holds an access program grant and wants to use it in the new deployment, link the cloud account in the Verification Portal and turn on access. That step has a lead time, so allow for it in your schedule.